**Market-level data in the Polywhaler plugin for Claude: what's covered?**

Five things are covered:

- Events ranked by whale volume (the volume of large trades) or by their buys with high trade scores. The trade score is Polywhaler's 0 to 100 reading of one Polymarket buy.
- Positions built from many smaller fills.
- Polymarket's crypto price markets.
- The Black Swan tail-risk radar.
- The Prophet's daily briefings.

One caution applies to the ranking by high-scoring buys. Polywhaler says that a high trade score is not evidence of insider trading, and that the score is an algorithmic estimate from public trading activity, not financial advice.